# How the worktree-isolation guard in Claude Code treats paths

A Claude Code session can be isolated in a git worktree, a working directory separate from the repository's main checkout. The worktree-isolation guard checks writes and command working directories so that operations don't reach that main checkout. It applies to interactive sessions, background sessions and worktree-isolated subagents alike.

Some locations are refused because they resolve to the wrong place. Bash, PowerShell and Monitor commands can all be stopped, with a message that contains `is isolated in the worktree <path>, but` and then the reason. These messages call the main checkout the "shared checkout". A command that would run there is reported as having a working directory that `resolved to the shared checkout`, and one that would run in another worktree inside the main checkout is reported with `is in a different worktree`. You don't need to act, since the message tells Claude how to proceed.

Other locations are refused because they can't be verified. When the session's checkout sits on a local disk and Claude uses a path that names a drive that isn't on your machine, a UNC share such as `\\server\share\file` or a `/net` automount path, the guard can't confirm that the path stays out of the shared checkout. It blocks the operation, and isolating the session in a worktree doesn't lift that block. The message for a write begins:

```text
This write was blocked because the path is network-shaped (a UNC share or /net automount spelling) while this session's checkout is local. Isolating cannot unblock it.
```

For a command, the message ends with `re-run the command from its local, plainly-spelled path`. Claude usually retries with the local spelling without your help.

Before v2.1.217, the guard compared only path text, so a UNC or `/net` spelling of a file inside the checkout wasn't blocked.